Engineers at manufacturing firms use a CAD companion to type any design question to Claude and read a full written answer. The vendor keeps the encryption key and safety-data storage itself, and its developer hopes that one blanket registration will cover all forty firms.

For this combination, Enterprise Frontier Safeguards (EFS) works customer by customer. EFS is in beta for customer traffic on select models and stores encrypted prompts and responses in a bucket that the vendor or customer holds. Open-ended prompts with open-ended output make the product promptable, and a promptable offering where the vendor holds the key and bucket requires each customer to be eligible.

The developer onboards every firm separately: check its eligibility, mark its user profile (the API record that distinguishes that firm's requests) as eligible, and wait for Anthropic to approve or decline. Not every approved company can offer EFS for promptable products, so an unsure vendor asks Anthropic before setup.